**Credential field guide: what each key opens for Claude usage and cost reports**

Someone hands you a credential and asks for a usage report. This guide says what it can reach. "Legacy API" here means the Usage and Cost API, whose endpoints are part of the Admin API.

**Console Admin API key.** Accepted by the legacy API.

**Access token with the `org:admin` scope.** Also accepted by the legacy API.

**Personal or service account key scoped to the organization.** Accepted, with a limit: it holds the permissions of the user or service account it belongs to.

**Any key scoped to a single workspace, workspace keys among them.** These do not work with the legacy API.

**Google Cloud credentials.** These replace the Admin API key on Claude Models on Google Cloud (Anthropic managed). Send the request for the legacy usage endpoint, the only legacy endpoint available there, through the organization-level base URL. `roles/claude.admin` is the sole predefined IAM role that permits it.

**Analytics API key.** This is the Claude Enterprise credential, and it does not open the legacy API. A Claude Enterprise parent organization is absent from Claude Console and has no Admin API keys, which leaves this key as its only means of reading usage and cost.

**API key with the `read:analytics` scope, created at the parent organization level.** With Centralized Management, it reads usage and cost for the parent's child organizations together in one report, through the Usage and Cost Analytics API (beta).

**Membership in a claude.ai Team plan organization.** This gives no route to the legacy API, because the Admin API isn't available to organizations on the Team plan.